**When `42.0` equals `42` in MCP header validation**

The strings `42.0` and `42` differ character by character, yet a Model Context Protocol (MCP) server checking a mirrored HTTP header against the JSON-RPC body should treat them as the same integer parameter value. A numeric comparison gives that result, and a string comparison does not. The recommendation, written at SHOULD level, is an implementation note in SEP-2243 (created 2026-02-04), which covers header standardization for the Streamable HTTP transport.